**Q: Inherited an eval from a teammate who left. It checks whether our Claude API travel assistant reports fares and schedule dates correctly. First thing to ask?**

Ask when the gold answers were last verified. Gold answers are the stored reference answers that the grader compares each response with. Fares and dates are live facts, meaning that they change after a case is written, and API responses and library versions belong to the same group. Any case that depends on one can go stale. With a stale key, a response that gives today's correct fare is marked wrong against the old one, so the failure comes from the key and says nothing about the model. If nobody knows the verification date, recheck those answers before trusting the scores.